The Claude for Financial Advisors plugin from Anthropic includes account-only systems rules, written for systems such as custodians that have no household object. They say that an account outside the confirmed set, the accounts the advisor said belong to the household, stays out of the household's figures and documents. The exclusion reaches even a note saying the account was left out. The stated reason is that the account may be another client's.